**I use Claude Code with an API key and often pause longer than five minutes. Can the prompt cache last longer?**

Set `ENABLE_PROMPT_CACHING_1H` to `1`, and Claude Code requests a 1-hour prompt cache TTL (time to live) in place of the default 5 minutes. On macOS, Linux or WSL:

```bash
export ENABLE_PROMPT_CACHING_1H=1
claude
```

The variable is intended for people who connect with an API key or through Amazon Bedrock, Google Cloud's Agent Platform, Microsoft Foundry, or Claude Platform on AWS. The longer lifetime has a cost: 1-hour cache writes are billed at a higher rate. If `CLAUDE_CODE_PROMPT_CACHE_TTL` or `CLAUDE_CODE_SUBAGENT_PROMPT_CACHE_TTL` is set, it takes precedence over this variable.